**Q: I'm wiring Claude Code hooks into our tooling. Can I react when a task gets created, and can a web endpoint handle worktree creation?**

Claude Code 2.1.84 added support for both. The new `TaskCreated` hook fires when a task is created via `TaskCreate`.

For worktrees, the same release gave the `WorktreeCreate` hook support for `type: "http"`. Your endpoint returns the path of the worktree it created in the response JSON, using this field:

```
hookSpecificOutput.worktreePath
```